**Can Claude handle payables in Light?**

Yes, once the Light connector from the Claude marketplace is connected. Light is a finance platform covering a company's spend, bills, cards and accounting, and its listing says a connected user can ask Claude to search bills and vendors and to manage payables. Two of the connector's tools, the named operations it makes available to Claude, deal with bills by name: `search_bills` and `get_bill_details`. A user might ask Claude to find the bills from a particular vendor and then show the details of one of them. The connector's work is scoped to that user's Light account and permissions.